Sending a PDF from disk to the Claude Files API in C# means opening it as a stream, labeling it with a name and a content type, and awaiting one call. The object that comes back is a `FileMetadata`, and the identifier for later requests is read from its `ID`. With the Anthropic C# SDK 12.41.0 or later, where no beta header is used, that one call is `client.Files.Upload`.

```csharp
var upload = new FileUploadParams
{
    File = new BinaryContent
    {
        Stream = File.OpenRead("paper.pdf"),
        FileName = "paper.pdf",
        ContentType = new("application/pdf"),
    },
};
FileMetadata meta = await client.Files.Upload(upload);
var fileId = meta.ID;
```